**Don't I have to publish a Claude Code plugin to a marketplace before it will load?**

No. Starting with version 2.1.157, Claude Code automatically loads plugins found in `.claude/skills` directories, with no marketplace required. That release also added a command that scaffolds a new plugin in `.claude/skills` for you:

```bash
claude plugin init <name>
```

Managing plugins got some typing help in 2.1.157 as well. The `/plugin` command gained autocomplete for its arguments, which covers subcommands, the names of installed plugins, and plugins from known marketplaces.